Each time Marcus asks Claude Code for an API test, he retypes the same reminders: use `supertest`, roll back database transactions, put mocks in the right folder. He wants to write them once for that package.

A per-directory skill holds such instructions and loads on demand when Claude finds it relevant. Marcus first creates the skill's folder inside the package:

```bash
mkdir -p packages/api/.claude/skills/api-testing
```

He then writes `SKILL.md` in that folder. It opens with frontmatter giving a `name` and a `description`, and the instructions follow in Markdown:

```markdown
---
name: api-testing
description: Testing patterns for the API package. Use when writing or modifying tests in packages/api/.
---

## Patterns

- Use `supertest` for HTTP assertions, not raw fetch
- Always wrap database tests in a transaction that rolls back
- Mock external services in `src/__tests__/mocks/`
```

Committing the folder gives the skill to everyone who clones the repository.